A publishing house has forty editors on Claude Desktop on 3P and has never rolled out a Claude Code configuration file to their laptops. Tomasz, its only administrator, wants to stop the small scripts that a few editors attached to their sessions, and he would rather not start maintaining another file.

These scripts are hooks, which run at set points in a session. Claude Desktop 20.24353.0 or later has its own `allowManagedHooksOnly` key. On a device without Claude Code managed settings, Tomasz can set that key to `true` in place of deploying managed settings, and users' hooks stop.

The shortcut has a cost: Claude Desktop's key also stops every plugin's hooks. If the company depends on a plugin hook, Tomasz needs the Claude Code managed settings version of `allowManagedHooksOnly`, where a plugin that the same settings install and turn on keeps its hooks.